The operations manager at a neighborhood arts center has watched a colleague review fundraising drafts from Claude for Nonprofits, used in Claude Cowork. He has Claude drafting a board update and a job posting, and he wonders whether these need a separate checklist.

The same review works for a board update, a job posting, or any other draft. He checks that every figure and claim has a source he can verify, that each missing figure, name, or date is marked with a bracketed placeholder, and whether any fact appears that he didn't provide, in which case he asks Claude for its source.

Once those three questions are answered, he makes one of three decisions: use the draft, revise it, or start over.